**Ending one waiting call while its script carries on**

A waiting call can end with an error while the script that made it keeps going. In Claude Managed Agents (beta) with async tools, the session may then switch to `running` on its own. The close might also be put off until the thread runs next, for instance following a `user.message` from you, and confirming the call before then won't let it through. What sets this off is an update to the agent's tools, on the primary thread, that removes the tool the call uses.